**Q: Everyone talks about getting the first token out fast. Our Claude agent drafts a report, and people read it only once it's complete. Should first output be our metric too?**

Probably not. For a chat or agent whose user wants the finished result, the wait that usually matters is the whole task's time. Your readers are waiting for the completed report, so measure from the start of the task to its end, counting every Claude API call and every tool run. That metric is called time to last token (TTLT). Time to first visible output is the usual choice for a different kind of application: a voice turn, or a chat that streams while someone watches.